Claude Whiteboards, the shared board for working through ideas with Claude, is offered in beta on the Pro, Max, Ultra, Team, and Enterprise plans. It runs on web, Claude Desktop, and Claude Mobile. Team plans have it on by default. Enterprise plans have it off by default, and it stays off until it is turned on in Organization settings > Artifacts. Claude for Teachers does not include Claude Whiteboards yet.